While examining her team's weather-data server with a Model Context Protocol (MCP) inspection tool, Nadia traces a failure to a bug in the Python library the server is built on. She drafts a message asking the people rebuilding the inspection tool to fix it.

That request would reach the wrong group. Three areas are out of scope for the MCP Inspector V2 Working Group: the core MCP specification, MCP SDK maintenance (TypeScript, Python or any other language SDK) and MCP server implementations. Nadia's Python SDK bug falls under SDK maintenance, and a defect in her weather server's own code would be excluded too. The group's scope centers on the `modelcontextprotocol/inspector` repository: Inspector Core, the Web, CLI and TUI (terminal UI) Inspectors, and their testing apparatus. A problem in one of those belongs with this group.